# Postmortem: The Agent That Was Archived "For the Weekend"

**What happened.** A team running Claude Managed Agents (beta) through the Python SDK wanted to trial a new system prompt. An engineer copied the production agent, a saved configuration that sessions start from, and then tried to get the original out of the way. Agents have no `delete` method (session threads lack one too), so the engineer called `client.beta.agents.archive`, expecting to restore the agent on Monday.

**Impact.** Sessions already running continued. New sessions could not reference the archived agent, whether by bare ID or by pinned version. The agent was read-only, and because archiving is permanent, with no unarchive, the team had to move its callers to another agent.

**Root cause.** The trial never needed a second agent. The `agent` parameter on session create takes three forms, and the third covers this case:

```python
# 1. Bare string: the agent's latest version
agent = "agent_abc123"

# 2. Pinned reference: one specific version
agent = {"type": "agent", "id": "agent_abc123", "version": 3}

# 3. Overrides that apply to this session alone
agent = {
    "type": "agent_with_overrides",
    "id": "agent_abc123",
    "system": "Reply with a short summary first.",
}
```

Besides `system`, the override form accepts optional `version`, `model`, `tools`, `mcp_servers` and `skills`. Whatever is supplied changes that one session only.

**Actions.**
- Prompt trials now use `agent_with_overrides` against the existing agent.
- Production callers pass the pinned reference instead of the bare string.
- Calls to `agents.archive` require a second reviewer.